**Q: My understanding is that the initiating-coverage skill in Anthropic's financial-services repository hands back just one Word document. Is that right?**

A: No, its quality checklist requires two deliverables: a DOCX report and an XLS financial model. The skill sits in the equity-research vertical plugin of anthropics/financial-services, and the checklist has Claude confirm that both files were created and that both are named properly. The naming patterns are:

```
[Company]_Initiation_Report_[Date].docx
[Company]_Financial_Model_[Date].xlsx
```

The bracketed parts stand for the company name and the date. The spreadsheet is not optional. The same checklist lists a missing XLS financial model among the conditions that block delivery and labels it "MISSING DELIVERABLE".